**`claude daemon logs` and `claude daemon run`**

These two Claude Code commands concern the supervisor, which hosts background sessions. `claude daemon logs` follows the supervisor's log file at `~/.claude/daemon.log`, printing each new line as it arrives until you press `Ctrl+C`. `claude daemon run` runs the supervisor itself in the foreground of the current terminal and prints its log there.

```bash
claude daemon logs
claude daemon run
```